**Receiving the old task's output instead of the new answer (Python Agent SDK)**

A Python Agent SDK program that stops a task, asks something new, and then sees output from the earlier task has read the stream one time too few. This happens with `ClaudeSDKClient` when `query()` directly follows `interrupt()` and a single `receive_response()` loop comes after both. Two loops are needed, one for the interrupted work and one for the new request.

```python
# Inside an async with ClaudeSDKClient() as client: block
await client.interrupt()
async for message in client.receive_response():
    pass  # drain the interrupted task

await client.query("Just say hello instead")
async for message in client.receive_response():
    print(message)  # the new query's response
```